**Typing the response of a single-thread lookup in Claude Managed Agents. Which fields should my type include, and is `agent` merely an ID?**

Model `agent` as a snapshot of the agent. GetThread in Claude Managed Agents (beta) retrieves one thread, meaning one subagent's event stream in a multiagent session:

```
GET /v1/sessions/{session_id}/threads/{thread_id}
x-api-key: <key>
anthropic-version: 2026-10-21
anthropic-beta: managed-agents-2026-04-01
```

Alongside the `agent` snapshot, the thread carries `status`, `parent_thread_id`, `stats` and `usage`. The thread's past events have a separate paginated endpoint, `GET /v1/sessions/{session_id}/threads/{thread_id}/events`. From an SDK, the lookup is `client.beta.sessions.threads.retrieve` in Python and TypeScript, and `client.Beta.Sessions.Threads.Get` in Go.